**Checking my understanding: if an agent in an OpenShell sandbox hits `policy_denied`, it isn't expected to just give up on the request?**

That's right, with one condition. The openshell-policy-advisor skill, part of NVIDIA OpenShell's policy advisor guide and included in the anthropics/claude-quickstarts repository, says: "When a request fails with `policy_denied`, do not treat the denial as final if the user task still needs the request." The instruction therefore applies only when the user's task still depends on the request that was denied.

In that case the agent follows a proposal process. It reads the advisor guide, inspects the current policy, submits the narrowest proposal, waits on it, and tries the request again only after approval with `policy_reloaded: true`.